A student learning Terraform is writing her first bundle of instructions for Claude. She has one short note she could type inline and another file already saved on her laptop, and she is unsure what each entry needs.

In the `anthropic_skill` resource of the Anthropic Terraform provider (public beta), which manages a Claude skill, every file gets a `file` block. The block requires `path`, the file's path within the skill, such as `"my-skill/SKILL.md"`. It then takes exactly one of two arguments: `content`, the file's content as UTF-8 text, or `source`, the path of a file on disk to upload. A block must not set both, and it must not omit both.

```terraform
file {
  path    = "my-skill/conventions.md"
  content = "- lowercase keywords\n- one clause per line\n- prefer CTEs\n"
}

file {
  path   = "my-skill/SKILL.md"
  source = "${path.module}/my-skill/SKILL.md"
}
```